**Q: I want only our engineers to use Jira through Claude. I checked the Capabilities tab of a custom role in Claude Enterprise and it's not there. Where do I set it?**

Use the Connectors tab of the role editor, which sits next to the Capabilities and Permissions tabs. Capabilities cover Claude's built-in features. Connector permissions cover the apps and services connected to your organization, such as Slack, Google Drive, or Jira, and they control which connectors, and which tools on those connectors, a role can use.

One condition affects your plan: on Claude Enterprise plans, connector permissions apply only to members whose role is set to "Custom." Members with the User, Admin, or Owner roles aren't restricted by them.